`ZOOM_SDK_DOTNET_WRAP` is the managed namespace that the C# application layer uses in the Windows Zoom SDK wrapper architecture described by the Zoom plugin's guide "SDK Wrappers and GUI Integration" (Anthropic's knowledge-work-plugins repository). That C# layer is where the UI controls and business logic are kept. At the other end of the architecture, the native Zoom SDK is loaded dynamically via `sdk_dll_path`.